**How big was Anthropic's WideSearch run, and what does a model have to produce to score well? I want to judge how much weight the effort results deserve.**

Anthropic ran 200 WideSearch problems with 3 runs per configuration on August 1 to 2, 2026. The benchmark comes from Wong et al., "WideSearch: Benchmarking Agentic Broad Info-Seeking" (arXiv:2508.07999, 2025). Its tasks are broad web-research jobs, and grading looks at the completeness and accuracy of a many-row table. It is one of four benchmarks on which Claude Fable 5 at `medium` effort matched the default effort's accuracy for less money. Don't confuse this run with the one behind the cost-concentration chart, which used a separate set of runs on 20 problems.